`write:plugins` alone does not cover an API key's full job when it uploads plugins through the Claude Plugins API and also handles upload failures. The checks that reveal whether a failed upload was stored, such as listing a plugin's versions or getting the plugin, are read requests. A key that performs both the upload and these checks needs a read scope in addition to `write:plugins`.